**People keep saying "token provider" in our Idira SWA and Claude integration thread. Is that a service I have to deploy?**

No, it's a function in your own code. With Workload Identity Federation, the Anthropic SDK needs a JWT-SVID, the short-lived identity token from Idira Secure Workload Access (SWA), to exchange for an Anthropic access token. A token provider is a function you pass to the SDK that fetches this JWT-SVID from the SWA Agent. The token stays in memory, whereas the alternative setup has spiffe-helper write it to a file for the SDK to read.

Check two limits before choosing it. The function relies on a third-party SPIFFE library, such as the `spiffe` package in Python, and the approach isn't available in every language.